**Capabilities and Permissions tabs in the "View effective role" modal**

The "View effective role" modal on Claude Enterprise plans lists a member's assigned custom roles and presents their access on tabs. Its Capabilities tab shows each capability with a "Granted by [role name]" label that identifies the role that turned it on. Its Permissions tab shows each admin permission area with the effective level (No access, Can view, or Can manage) and which role grants it. The modal is read-only.